Picture a photo backup organizer whose agent hits the output limit partway through writing a file-moving command. The developer does not want half a command to run, or half a list of jobs to be handed out.

Anthropic's orchestration mode example for the Claude API (Python SDK, `claude-opus-5-6`) blocks both with a guard placed first in its dispatch:

```python
match block.name:
    case _ if response.stop_reason == "max_tokens":
        output, is_error = "cut off at max_tokens, so not run", True
    case "Workflow":
        output, is_error = run_workflow(
            self.model, block.input.get("subtasks", [])
        )
    case "bash":
        output, is_error = handle_bash_block(block)
    case _:
        output, is_error = f"unknown tool: {block.name}", True
```

Since the guard matches any name, no call from a truncated response executes, whether it is `Workflow` (the fan-out to parallel subagents) or `bash`. Each skipped call is still answered with a `tool_result` carrying that message and `is_error` true. Complete `bash` calls run locally with no sandbox.